When diabetes comes with retinopathy, a reviewer may need to see which diagnosis codes tell the severity levels apart before judging whether the documentation is specific enough. Auditors and CDI (Clinical Documentation Improvement) specialists can put that question to Claude in plain language: "Search for diabetes codes with retinopathy complications - which codes distinguish between severity levels?" The request belongs to the Clinical Documentation Improvement and Audit use case of the ICD-10 connector, Claude's integration with the 2026 ICD-10-CM and ICD-10-PCS codes.